"Which of the features we built are people calling, and from which apps?" A product manager at a recipe startup has to answer that before a planning meeting. Her team runs several MCP servers in Manufact, which its Claude marketplace listing calls "the cloud built for MCP".

The Manufact plugin, listed in the Claude marketplace, has six tools about servers: `list_servers`, `get_server`, `get_server_domain`, `list_server_events`, `get_server_client_breakdown` and `get_server_tool_breakdown`. It also provides `get_observability_overview`.

The two breakdown tools are the closest fit to her question, since one is named for a server's clients and the other for a server's tools. If she is unsure which server to examine, `list_servers` and `get_server` are the tools named for finding one. For a wider view, the plugin offers `get_observability_overview`, and `list_server_events` is the tool named for a server's events.